Kenji, a product manager new to building apps from Claude Code, keeps a sticky note of shortcuts on his monitor. He wants to know the fewest things to memorize for starting an app, changing it later, and looking at its data.

The Lovable plugin for Claude Code has three main commands, one for each of those jobs:

```
/lovable:build
/lovable:iterate
/lovable:db
```

`/lovable:build` creates a new app. When a project already exists and needs altering, `/lovable:iterate` sends it a change request. `/lovable:db` manages the project's Cloud Postgres database. Kenji can choose by asking what he is working on: nothing built yet calls for the first command, an existing project for the second, and the database for the third. All three connect to Lovable's AI-powered app builder.